**Passing the model check is not a waiver**

The model check in Claude's preserved thinking decides whether the current model can read a `thinking` block that another model produced. Passing it only admits the block to the next test. The reading model then applies the prefix check, which requires that the conversation before the block is unchanged. For a conversation moved up on the Claude API, say from Claude Sonnet 5.5 to Claude Opus 5.5, an edit made ahead of the move still breaks the prefix afterward.